If Anthropic and the proxy of a Claude Enterprise MCP tunnel can't complete their TLS handshake, the evidence is in the proxy's log. Once you have checked the tunnel client's connection, read the `mcp-proxy` output and look for either of two messages, `refused inner TLS handshake` or `tls handshake failed`, which identify the handshake as the failing step.